# Code review: a `tools` array for the Claude Messages API

A developer submitted this JSON for an agent built on `POST /v1/messages`, with a note that the wait tool would be appended later, once a job turned out to be slow.

```json
[
  {"type": "web_search_20260209", "name": "web_search", "response_inclusion": "excluded"},
  {"type": "tool_search_tool_bm25_20251119", "name": "tool_search_tool_bm25_20251119"},
  {"type": "tool_search_tool_regex", "name": "tool_search_tool_regex"}
]
```

**Web search: wrong version for the field.** Of the types `web_search_20260209` and `web_search_20260318`, only the second has `response_inclusion`. Switch the type. Note also what `"excluded"` covers: it drops the nested `server_tool_use` and result block pair when a completed `code_execution` call in the same turn consumed the result. Direct calls, and `code_execution` calls that paused before completing, still return full results so they can be sent back next turn. The default is `"full"`.

**BM25 tool search: wrong name.** The date belongs only in the type. The name must be `tool_search_tool_bm25`, which is what the model calls and what appears in `tool_use` blocks.

**Regex tool search: fine.** The type may be `tool_search_tool_regex` or `tool_search_tool_regex_20251119`, and the name `tool_search_tool_regex` is correct.

**Wait tool: add it now.** Declare `wait_20261101` from the first request so that `tools` stays the same throughout the conversation. A request must include it once `messages` holds a `tool_result` whose `status` is `running`, or a later result for the same call.

The corrected version:

```json
[
  {"type": "web_search_20260318", "name": "web_search", "response_inclusion": "excluded"},
  {"type": "tool_search_tool_bm25_20251119", "name": "tool_search_tool_bm25"},
  {"type": "tool_search_tool_regex", "name": "tool_search_tool_regex"},
  {"type": "wait_20261101", "name": "wait"}
]
```